**Change request: reach an internal MCP server by IP address from a Docker Compose stack**

**System:** self-hosted Claude Managed Agents, Docker Compose install.
**Goal:** give agents the tools of a Model Context Protocol (MCP) server at `10.20.0.15`.

**Why an address:** another group controls the server's DNS records. An IP address is the right choice in that case, and also when a server lies outside `10.0.0.0/8`, `172.16.0.0/12`, and `192.168.0.0/16`.

**Preconditions:** the MCP server's certificate includes the address. We trust our other allowed MCP servers, since they can redirect requests to a listed address.

**Phase 1: trust our certificate authority.** Our own authority signed the certificate, so its certificate, saved as `ca.pem`, reaches the server before the host is allowed. If `.env` already sets `SSL_CERT_FILE`, add the certificate to the file it names. Ours doesn't, so:

1. Place `ca.pem` next to `docker-compose.yml` and run `chmod go+r ca.pem`.
2. Uncomment the mount to `/etc/cma-server/ca.pem` in `docker-compose.yml`. Repeat the mount in the `cma-server` service's own `volumes:` list if it has one.
3. Set `SSL_CERT_FILE=/etc/cma-server/ca.pem` in `.env`.
4. Open a terminal where no `ANTHROPIC_`, `CMA_`, `SSL_CERT_`, or proxy variables are set. With the `COMPOSE_FILE` value or `-f` options that started the stack, run:

```bash
docker compose up -d --force-recreate cma-server
```

**Phase 2: allow the address** in the settings file, then apply the change:

```yaml
mcp:
  allowed_hostnames:
    - 10.20.0.15
```

**Phase 3:** use `10.20.0.15` as the host in the agent's HTTPS MCP server URL.